**File-backed memory handler**

A file-backed memory handler is what a developer implements to persist an agent's knowledge across sessions in the Claude Cookbook on context engineering (published March 20, 2026). The developer writes the handler, and the model drives it itself. The result is that Session 2 picks up where Session 1 left off. The developer can also guide what the agent writes to `/memories`. This is the cookbook's approach to memory, the structured note-taking strategy that Anthropic's API supports through the memory tool.